**I heard the MCP Agents Interest Group is going to standardize how agents do planning and memory. Should I hold off on choosing an agent framework?**

That isn't the group's job. Building or standardizing general-purpose agent frameworks and runtimes is out of scope for the Agents Interest Group of the Model Context Protocol (MCP). The exclusion covers internal choices about planning, memory, model selection, and orchestration. The group focuses on behavior at MCP interoperability boundaries rather than on the implementation internals of a host or server. What it does evaluate is which gaps in interacting with agent-backed systems over MCP need protocol support, and whether an Agents Extension is needed to complement Tasks.